**Which event ends a thread stream's read loop?**

*I copied my Claude Managed Agents session loop, which breaks on `session.status_idle`, over to a subagent's thread stream. Is that the right exit condition there?*

Change it to `session.thread_status_idle`. The Managed Agents beta emits that event when a session thread's turn completes and the thread goes idle, so it is the signal for a thread stream's read loop to exit. `session.status_idle` is the exit event for the session-level loop. In the Python SDK, with `stream` as the open thread stream:

```python
for event in stream:
    match event.type:
        case "session.thread_status_idle":
            break
```

Handlers for `event_delta` and `agent.message` go in the same `match` block.